A version string such as `2026-10-21` accompanies a request that downloads an Artifact's content through the Compliance API, and it travels in the `anthropic-version` header. The Download Code Artifact Content endpoint (`GET /v1/compliance/apps/code/artifacts/{artifact_id}/content`) also accepts a second string header that a caller may leave out, named `x-api-key`. In curl, the version header is written like this:

```bash
-H 'anthropic-version: 2026-10-21'
```